**Agent integration in plugin-dev's command-development skill**

Agent integration, as the command-development skill of the plugin-dev plugin describes it, lets a Claude Code plugin slash command launch a plugin agent for complex tasks. The command's prompt names the agent:

```markdown
---
description: Deep code review
argument-hint: [file-path]
---

Initiate comprehensive review of @$1 using the code-reviewer agent.
```

Here `$1` is the command's first argument and `@` makes it a file reference. The named agent must exist in the `plugin/agents/` directory. Claude launches it with the Task tool.